**Q: I'm new to this. I want Claude to invent test inputs for my prompt using the Claude Cookbook's synthetic test data recipe. How do I show which parts of my prompt are the blanks?**

A: Write your prompt as a Python string and wrap each blank in double curly brackets. The recipe "Generate synthetic test data for your prompt template" calls these placeholders "variables". Its helper `extract_variables(prompt_template)` finds them with a regular expression and returns the names as a set:

```python
import re

def extract_variables(prompt_template):
    pattern = r"{{([^}]+)}}"
    variables = re.findall(pattern, prompt_template)
    return set(variables)

prompt_template = "Policies: {{DOCUMENTS}}\nQuestion: {{QUESTION}}"
variables = extract_variables(prompt_template)
```

Here the identified variables are `DOCUMENTS` and `QUESTION`. The pattern matches double brackets, so a name in single brackets is not picked up.